Working with an undocumented or not yet supported corner of the Claude API from Java raises two problems: getting an extra value into the request and getting an extra value out of the response. The Anthropic Java SDK handles both even though its types describe the documented API. Outgoing extras are set with `putAdditionalHeader` for a header, `putAdditionalQueryParam` for a query parameter and `putAdditionalBodyProperty` for a body property. Incoming extras are read by calling `_additionalProperties()`.